**I'm new to this and only have a Free Claude account. Do I need to be on Pro or Max before I can start a Team plan?**

No, a Free account works, as long as it's on your work email. Anthropic describes two routes for starting a Claude Team plan. If you already have a Free, Pro, or Max account registered to your work email, go to claude.ai/upgrade from that account. Otherwise, sign up at claude.ai/login with your work email and choose the Team plan. Both routes use a work email. As announced on July 16, 2026, a new Team plan bought on claude.ai needs only two seats, down from five, in the locations where the Team plan is available.